**Q: Anything I should double-check before hitting Add on my AWS KMS key ARN in Claude?**

Compare one value. When you add an AWS KMS key as a customer-managed encryption key (CMEK), the dialog box shows an **Organization ID for the key policy**. Make sure your key policy in AWS contains that ID before you paste the ARN into **KMS key ARN** and click **Add**. The check applies on both Claude Platform and Claude Enterprise. The ID belongs in the condition of the policy statement that lets Anthropic's IAM role encrypt and decrypt, in place of `<ORGANIZATION_UUID>`:

```json
"Condition": {
  "StringEquals": {
    "kms:EncryptionContext:anthropic:org_uuid": ["<ORGANIZATION_UUID>"]
  }
}
```

Use the UUID without the `org_` prefix, and leave the condition in the policy, because verification fails without it.